Hoping to reread the web pages Claude consulted while drafting a market summary in Word, Noor opens her trace viewer and finds only a host name and some numbers.

Her Claude Enterprise organization sends Claude for M365 telemetry to a custom OpenTelemetry collector. The content attribute `tool.output` on an `agent.tool_execution` span holds the serialized tool output, truncated per the attribute size cap, and `tool.output_chars` gives the full length in characters.

Three tools record a summary. For `web_search`, Noor sees the number of results and the API's error code, or `ok`. For `web_fetch`, she sees that code, the host, and the length of the page's data in characters, which for a PDF is the length of its base64 text. For `tool_search_tool_bm25`, she sees the number of results. Web fetch and tool search run only with a Claude account sign-in.